`terraform destroy` doesn't treat every resource alike when the Anthropic Terraform provider manages Claude Managed Agents on Amazon Bedrock. An agent (`anthropic_beta_bedrock_agent`) is archived permanently. A memory store (`anthropic_beta_bedrock_memory_store`) or a memory (`anthropic_beta_bedrock_memory`) is deleted. Of these beta types, agents and memory stores have deletion protection: while `deletion_protection` is on, the provider stops with an error instead of destroying or replacing them.